A three-person company making software for bicycle repair shops has no wish to manage an encryption key. Its developer is about to paste a dummy key ID into a settings call just to fill the field.

No placeholder is needed. In Enterprise Frontier Safeguards (EFS) for platforms serving Claude from Google Cloud, a beta that Google Cloud labels Preview, your own key is optional. Without one, skip the Cloud KMS steps and leave out the customer-managed encryption key (`cmek`) settings. The Python SDK call, made with an admin sign-in because a Console Admin API key can't save buckets, takes the number of the project that calls Claude and `storage`:

```python
client = anthropic.Anthropic()

controls = client.beta.organization.providers.google.projects.data_controls.update(
    "123456789012",
    storage={
        "type": "enabled",
        "buckets": {
            "us": {
                "project_number": "BUCKET_PROJECT_NUMBER",
                "bucket_name": "YOUR_BUCKET_US",
            },
        },
    },
)
```